A data analyst runs Claude Code in her company's self-hosted environment and hits two errors. A database client can't connect at all, and a command-line tool that ships with its own list of trusted certificates rejects every HTTPS connection.

Her sessions sit behind the self-hosted Agent Proxy (public beta), and each error has its own cause. The runner egress rule, which sets what a session can reach from its runner, blocks programs that connect without the proxy. Database clients are an example, as are tools that ignore the session's proxy settings.

The certificate error arises because the proxy decrypts HTTPS, using an interception certificate authority (CA) that sessions trust. A tool with a trust store of its own needs the proxy's CAs added to that store.